**Q: Every month I do the same kind of reporting in Claude Cowork, with the same folders and the same background. Is there something that keeps all of that in one place?**

Use a project. Projects in Claude Cowork keep folders, instructions, and memory together for recurring work, which suits a monthly report that draws on the same material. On accounts with the legacy setup, where **Chat** and **Cowork** are separate options in the message box, the picker below the box reads **Project or folder** in Claude Desktop. On claude.ai it reads **Project** and lists your projects. Working in a folder on your computer requires Claude Desktop.